**Moving a live Linked billing app's redirect URI to another domain**

A redirect URI can move off the homepage's domain once a Linked billing app (Claude Platform OAuth, beta) is live, as long as the organization proves each such domain. Editing a redirect URI or the homepage is the only thing that prompts a request for proof; renaming the app doesn't. Every domain of the app gets checked at that point, including unchanged ones, and the uncovered ones are named in the Console's **Prove your domain** dialog box. Organizations with invoiced billing skip this check.